Missing approval and lack of eligibility are reported separately when an Admin API request to register a Google Cloud bucket for Enterprise Frontier Safeguards (beta) customer-owned storage fails. If Anthropic hasn't approved the organization for the feature, `error.details.error_code` is `grant_required`. If the feature isn't offered to the organization, look at the `message` for the reason or for a request to contact the Anthropic account team; the code in that case is `organization_not_eligible`.